When a company wants its staff to receive a Claude plugin from a central place instead of each person adding it on their own, the plugin typically comes through a private marketplace run by the organization's admin. Plugins package workflows and knowledge so Claude can do a given job. Organization-distributed ones therefore work differently from those an individual adds in Claude Desktop or on the web, which are simply saved to that individual's account.